# How to run a brand review with Anthropic's Marketing plugin

The Marketing plugin in Anthropic's GitHub repository `anthropics/knowledge-work-plugins` includes a skill named `brand-review`. It compares marketing content with a brand's voice, style guide and messaging pillars (the key themes a brand keeps communicating), flags each deviation by severity, and proposes specific before/after fixes. The plugin is primarily designed for Cowork, Anthropic's agentic desktop application, and it also works in Claude Code.

**Step 1. Install the plugin.**

```bash
claude plugin marketplace add anthropics/knowledge-work-plugins
claude plugin install marketing@knowledge-work-plugins
```

**Step 2. Start the review.** Run `/brand-review`, whose argument hint is `<content to review>`. A plain request also triggers the skill: ask to review, check or audit content against brand guidelines.

**Step 3. Supply the content.** Four forms are accepted:

- text pasted directly into the conversation
- a file path or a knowledge base reference, such as a Notion page or a shared doc
- the URL of a published page
- several pieces at once, for batch review

**Step 4. Settle which guidelines apply.** The skill determines this automatically. When local settings contain a configured brand style guide, Claude is instructed to use it automatically. When none is configured, the skill has Claude ask:

> "Do you have a brand style guide or voice guidelines I should review against? You can paste them, share a file, or describe your brand voice. Otherwise, I'll do a general review for clarity, consistency, and professionalism."

Answer by pasting the guidelines, sharing a file or describing the voice in your own words. If you provide nothing, the general review applies.